Three kinds of interruption leave reasoning from Claude Sonnet 5.6 or Claude Opus 5.6 unsummarized on the Claude API: a refusal, an error, and a limit, of which `max_tokens` is one example. The cause is timing. These models' summaries come after the reasoning in a block ends, so reasoning that gets cut off never reaches the point where its summary would arrive. Whether the request streamed makes no difference. The result is a `thinking` block, the content block for Claude's reasoning, that has no summary.